# Team style guide: rules for `provider "anthropic"` blocks

These conventions apply to configurations that use the Anthropic Terraform provider with the Claude API. Cloud platforms take different arguments.

**Rule 1: Pin the organization.** `organization_id` is required. Copy it from Organization settings in the Claude Console or from `ant auth status`. Add the optional `workspace_id`, found under Workspaces in the Console, when the credential allows it.

**Rule 2: Know where each block's credential comes from.** The lookup begins with `profile`, `api_key` or `auth_token` in the block. It then tries `ANTHROPIC_API_KEY`, `ANTHROPIC_AUTH_TOKEN`, the profile that `ANTHROPIC_PROFILE` names and the federation environment variables. The active profile is the last resort, so any of those sources overrides it.

**Rule 3: Isolate Claude Tag.** The beta `anthropic_beta_claude_tag_*` resources manage Claude Tag in Slack for a Claude Enterprise organization and authenticate with an Enterprise Admin API key. They get a dedicated configuration or provider block, pinned to the Enterprise organization. If they share a configuration, every other block sets `profile`:

```hcl
provider "anthropic" {
  organization_id = "00000000-0000-0000-0000-000000000000"
  profile         = "platform-admin"
}
```

A block without it can fall through to `ANTHROPIC_API_KEY` and pick up the Enterprise key.

**Rule 4: Treat an edit to `organization_id` as a reviewed change.** The provider may halt with `Resource belongs to another organization` after a switch, yet that halt isn't assured. Read the plan for anything being created a second time. Applying such a plan leaves the original resource in place with Terraform no longer tracking it.